Claude can check its own work when a single command runs the tests and the build, and it gains knowledge of a team's stack, company and domain when it can query at least one internal system through a team-designed tool. An MCP server is one example of such a tool. Code checks repeated by hand should become verification skills. Together these make up the technical prerequisite that Anthropic set out on December 17, 2026 in "The path to an AI-native SDLC".